Claude Code for GitLab CI/CD, an integration that is currently in beta, is built on top of the Claude Code CLI (command-line interface) and the Agent SDK. That foundation enables programmatic use of Claude in CI/CD jobs and in custom automation workflows. In the quick-setup job, for instance, the pipeline script installs the CLI and then calls the `claude` command with a prompt passed through `-p`.